**We deploy Claude Fable 5.2 on Google Cloud and Microsoft Foundry, plus one Claude Managed Agents agent. One fast mode config for all three?**

You need a different answer for each.

- **Claude Models on Google Cloud:** set `speed: "fast"`. It works on both the Anthropic managed and Google managed options; on Google managed, Google Cloud sets the prices.
- **Microsoft Foundry:** for deployments hosted on Anthropic, fast mode has its own model ID. Send requests to a `claude-fable-5-2-fast` deployment and leave `speed` out.
- **Claude Managed Agents:** remove `speed: "fast"`.

Also strip `speed: "fast"` on any platform or hosting option where fast mode isn't listed as available for the model you're moving to.